On a Monday morning, Dmitri notices that his insurance firm's claims service has stopped hearing about events from Anthropic. He manages everything in Terraform and assumes he can flip a setting there to start deliveries again.

He can check the status in Terraform, but he has to change it through the API. In the Anthropic Terraform provider (public beta), each item of the `anthropic_beta_organization_webhooks` data source has a `state` attribute. It says whether deliveries are sent to the webhook endpoint, and its value is either "disabled" or "enabled".

Terraform does not change `state`. To disable an endpoint, or to enable it again after the API disables it, Dmitri uses the API. Before doing so he can read the same item's `disabled_reason`, which says why Anthropic disabled the endpoint automatically if that is what happened.